The sandbox-per-session pattern gives every session in a self-hosted Claude Managed Agents environment (beta) a filesystem of its own, automatically. That matters for shared memory stores. A store mounts at one path under `/mnt/memory/`, so two sessions on the same filesystem cannot both mount it at once. With one sandbox per session, each session has its own place for that path, and sessions that share a store can run side by side. A single host can run many of these sandboxes.